**How to start using MCP Tasks**

A developer who wants MCP servers to run long calls as background jobs (MCP Tasks, in beta on Claude Managed Agents as of December 9, 2026) begins at session creation. At that point the developer turns on async tools. The value to pass is `{"type": "enabled"}`, and the setting that takes it is `async_tools`:

```json
"async_tools": {"type": "enabled"}
```